**Q: Python example of a locked-down toolset for Claude Managed Agents?**

This toolset entry for Claude Managed Agents (beta) disables every built-in tool by default and enables three, which suits a support agent that drafts replies and reads a help center:

```python
tools = [
    {
        "type": "agent_toolset_20260401",
        "default_config": {
            "enabled": False,
            "permission_policy": {"type": "always_ask"},
        },
        "configs": [
            {
                "name": "read",
                "enabled": True,
                "permission_policy": {"type": "always_allow"},
            },
            {
                "name": "write",
                "enabled": True,
                "permission_policy": {"type": "auto"},
            },
            {
                "name": "web_fetch",
                "enabled": True,
                "allowed_domains": ["help.example.com"],
                "permission_policy": {"type": "auto"},
            },
        ],
    },
]
```

Each `permission_policy` decides how calls are handled: `always_allow` runs them, `always_ask` holds them for approval, and `auto` lets the server allow, deny or pause each one. The `always_ask` inside `default_config` acts as a fallback: if you enable another tool later and give it no policy of its own, it uses `always_ask`.